Finding no activity in your security information and event management (SIEM) system does not prove that nothing changed in Security posture. The activity could still be on its way, and some changes are never recorded by the feed at all. For those two reasons, an alert of the form "no activity was seen" is unreliable, and rules built on the Compliance API Activity Feed should trigger only on activities that have been stored.